The defect-search benchmark is an Anthropic-internal test built for jobs too big for one context window. Agents running on Claude Managed Agents hunt for 130 planted defects in roughly 22 million tokens of code, drawn from 14 public Python package sources and divided into 201 parts. Grading is deterministic. Every configuration of model, effort level and architecture was run ten times, in October and November 2026, and each result is given as a mean F1 score (which combines precision and recall) alongside a mean cost per run.